**The tunnel CA outlives its server certificates**

The certificate authority (CA) of a Helm-deployed Claude Platform MCP tunnel (research preview) stays the same through every server certificate renewal. With programmatic access, the `-cert-renew` CronJob signs locally using the CA stored in the Secret; it makes no API calls and needs only the Kubernetes RBAC that the chart grants. Without programmatic access, you sign using the `data/ca.crt` and `data/ca.key` files kept from install, and must not regenerate them. Either way, the proxy hot-reloads the new certificate from the Secret mount.